**I'm graduating soon, and I gather DoorDash's CTO sees growing up with AI tools as a plus for new hires. Did I get that right?**

Yes. Asked by Boris Cherny in an Office Hours interview what he would tell new grads, DoorDash co-founder and CTO Andy Fang said to stay curious and play around with the tools. He noted that new grads are picking AI up quickly in a lot of ways. What excites DoorDash about new-grad talent, Fang said, is people who have grown up with this way of working and can surprise the company with uses of technology it did not previously think possible.